**Printing a Claude reply as it is generated (Python)**

A Python program that shows a Claude reply piece by piece, and still needs the complete message afterward, stops calling `create()` and opens a stream. It loops over `text_stream` to print text without delay, then collects the whole message with `get_final_message()`. In the Anthropic Python SDK, the method that opens the stream is `client.messages.stream()`, shown with the request parameters unpacked from `request`:

```python
with client.messages.stream(**request) as stream:
    for text in stream.text_stream:
        print(text, end="", flush=True)
    message = stream.get_final_message()
```